**Once I've logged Claude's thinking blocks, can I drop them from the history before returning the next tool result?**

Keep them. In a Messages API tool loop with interleaved thinking (Claude's reasoning between tool calls), each response goes back whole, thinking blocks included, as the assistant message when you return the next `tool_result`. In Python, with `messages` as your conversation list:

```python
messages.append({"role": "assistant", "content": response.content})
messages.append({
    "role": "user",
    "content": [
        {"type": "tool_result", "tool_use_id": tool_use_id, "content": result}
    ],
})
```

Here `tool_use_id` is the `id` of the `tool_use` block being answered, and `result` is your tool's output. Caching is affected too: more thinking blocks sit between tool results, so dropping or clearing one invalidates more of the cache.